Removing the mark comes second, not first, when a platform re-marks a zero data retention (ZDR) customer for Enterprise Frontier Safeguards (EFS) on Claude Platform. Once the Anthropic account team has confirmed the change, the order is:

1. Move the customer's ZDR requests to 30-day retention, or pause them.
2. Remove the old mark.
3. Mark the customer again.
4. Check their status.

These steps end the customer's ZDR. The customer's requests move to a workspace with EFS on only after Anthropic approves the user profile.